**Session budgets and spend limits for agent loops**

A session budget in Claude Managed Agents and a workspace spend limit are the two controls to set when an agent loop has a few very costly runs. The budget's amount is given in cents, so "500" means $5. Session budgets count as a tradeoff lever, meaning they exchange cost for intelligence. The workspace spend limit acts as the backstop behind all cost levers on Claude Platform.